**Q: If my DCF is done and it gives a price target, that's enough for the initiating-coverage skill to move on to charts, correct?**

No, a discounted cash flow (DCF) analysis alone does not pass. The initiating-coverage skill in Anthropic's financial-services repository lists four checks between Task 3 (Valuation Analysis) and Task 4 (Chart Generation). A price target must be determined. The valuation must use multiple methods, with DCF plus comparable companies as the minimum. The DCF sensitivity table must be complete. Finally, the comparable companies table must include a statistical summary. A DCF with a price target meets the first check, but without comps the second and fourth remain open.